"If I call, will they ring my parents?" That question has kept Aisha, an apprentice electrician living at home, from using the helpline listed in Claude's crisis support banner.

Generally, a crisis helpline won't contact her family or anyone else. Conversations with helpline support personnel are kept confidential. The main exception applies when a responder believes there is an immediate, serious safety risk, and even in that case the responder will typically try to work with her first.

Policies differ slightly from one helpline to another, so Aisha can ask about confidentiality as soon as she connects. She can also stay anonymous, because giving a name or identifying details isn't required. Helplines are listed at claude.findahelpline.com.